The `auto_raise` field on a Claude Enterprise member's per-user spend limit (Claude API, beta) reacts to writes made before Anthropic reverts the limit. Setting a different amount, through the API or in claude.ai, ends the raise for good: `auto_raise` becomes `null` and no revert happens, even if a later write puts the raised amount back. Setting the same amount keeps the raise, and the limit still reverts. An automatic approval in a later period can start a new raise on the same limit.